Claude Fable 5.2 can be the starting model when work needs the highest available capability on Claude Platform. Its design targets are demanding reasoning and long-horizon agentic work. Three example use cases illustrate the fit: agent sessions that run for hours, multistep deep research, and analysis carried through to a finished document, spreadsheet, or deck.